**Q: I pulled our Claude Enterprise activity numbers on Tuesday, pulled the same days again on Friday, and the counts moved slightly. I assumed this data was real-time and final. Is something broken?**

Nothing is broken. Data from the Claude API's Get Activity Summaries endpoint (`GET /v1/organizations/analytics/summaries`) is neither real-time nor final on first read. It typically becomes available with a 1-day lag, and it may be revised by a few percent over the following days. A small shift between Tuesday and Friday fits that behavior.

The lag varies by query, so one day is typical but not fixed. If you request a date that is too recent, the error names the latest available day, which tells you how far the data currently reaches. Calls need an API key with the `read:analytics` scope.